The owner of a three-person design agency logs hours and invoices in a custom app. Each quarter she wants to know where the money is really made, and she dreads assembling charts to find out.

Caffeine's listing in the Claude marketplace says that apps built with this AI app builder do more than serve as tools. In its words, an app's data becomes "a living model of your business you can simply ask." The user poses a plain-language question, and the listing's own example matches hers: "which project is most profitable?" Caffeine says the user gets an answer instead of building a dashboard, so the software doubles as a source of insights. If her hours and invoices lived in a Caffeine app, she would, by that account, type the question and read the reply.